Sign-in tokens and Microsoft Graph requests never pass through an Anthropic service when an agency member uses Claude Desktop with Microsoft 365, because the Microsoft 365 connector in Claude for Government operates on the member's own device. The member authenticates with their own Microsoft account, and the traffic stays between that machine and Microsoft. This covers the calls and tokens only: a message or document that Claude pulls into a conversation gets the same handling as any other content the member sends to Claude.